**Q: In Claude Code's auto mode, the classifier always gets to decide on writes to things like `.vscode` or `.husky`, right? I'm about to add `--restricted` to my launch command and assume nothing changes there.**

That assumption is wrong. Directories like `.vscode` and `.husky` are protected paths, the small set of locations that hold repository state and Claude's own configuration. Normally, `auto` mode routes writes to them to the classifier, the model that reviews actions instead of you, and the classifier decides.

In a session started with `--restricted`, the classifier can't approve protected-path writes. Don't count on it clearing an edit to `.vscode` or `.husky` once you add the flag. `--restricted` requires Claude Code v2.1.248 or later.